The prefix tells you where Claude Tag runs Claude's sessions for a Slack workspace: `env_` marks an environment, and `ccpool_` marks a self-hosted runner pool. The value in force comes from whichever settings level is nearest among those that set one. Both forms share a single field, `environment_id`, which the `anthropic_beta_claude_tag_slack_workspaces` data source of the Anthropic Terraform provider reports inside each workspace's `settings`.